Tomás manages a publisher's Claude Enterprise rollout and wants to divide staff into teams this week, figuring he can reshuffle later.

That choice of group structure is the Structure & Identity decision. It comes first in a Claude Enterprise deployment and takes the most work to change later, so Tomás should check six prerequisites beforehand.

Four are must-dos. One insures against lockout: at least two members hold the Owner role, assigned directly, and with identity provider (IdP) role mappings they also sit in the group mapped to Owner before it is saved. Three block group setup outright: the IdP connection with single sign-on enforced, the provisioning app in the IdP, and a verified domain with claiming on.

The other two, a naming convention for groups and an identified billing owner, can run in parallel.